Claude Opus 5.6 is the recommended starting model for most workloads when building agents with Claude. To reduce cost from that baseline, try a lower effort level or move to a lower-cost model, either Claude Sonnet 5.6 or Claude Haiku 5.5. The options should be compared on cost per completed task, which is the measure Anthropic suggests for choosing among them.